**Why the road trip planner checks its session cookie**

The server's credentials can see all sessions in the workspace, and a session cookie is input supplied by the browser. Given both facts, the road trip planner in anthropics/claude-quickstarts makes each cookie-taking route, including any newly added route that touches a session, run a check ahead of all other API calls and refuse on a null result. That check is `ownedSession()`, which lives in `src/lib/client.ts`.